**Q: How long can a session sit idle in the Zoom Video SDK for Linux, and can I turn the timeout off? Also, I can't find a field called `autoLoadMultiStream`.**

A: The idle timeout is set by `sessionIdleTimeoutMins` in `ZoomVideoSDKSessionContext`, the struct passed to `joinSession`. Its value is in minutes, the default is 40, and 0 means the session never times out.

For the second question, the bool field that auto-loads multiple streams is spelled `autoLoadMutliStream`, with "Mutli" rather than "Multi", in the Linux API reference of the Zoom plugin's video-sdk skill:

```cpp
unsigned int sessionIdleTimeoutMins; // 0 = never timeout, default 40
bool autoLoadMutliStream;            // Auto-load multiple streams
```